Two Claude Code sessions working at the same time should not collide on files. The collision is prevented by giving each task a separate checkout on its own branch, which Git calls a worktree. In practice the engineer opens a terminal per task and starts Claude Code with the `--worktree` option, for instance `claude --worktree fix-rate-limit` in one terminal while `claude --worktree feature-auth` runs in a different one.